**When recording is off without `snapshot: false`**

Claude Code normally records a session's system prompt on the first request, but one startup mode leaves recording off by default when the session isn't a cloud session. In that mode a Claude Agent SDK app has to opt in by putting `snapshot: true` on the object form of its system prompt. The mode is bare mode, which Claude Code enters when `CLAUDE_CODE_SIMPLE=1` is set or when the SDK passes `--bare` through `extraArgs`.